Tomás, an audit senior, distrusts any assistant that comments on a workbook after glancing at the first tab. A junior once gave him a confident explanation of a revenue figure that ignored a schedule two sheets over, and the explanation was wrong.

Claude in Excel addresses his worry by reading before it answers. When asked about a model, it goes through every sheet and only then explains how they connect. In the Claude Academy tutorial on validating an ASC 606 revenue recognition model, it read all six sheets before responding. Doing so prevents errors that come from incomplete context, and it gives Claude a baseline for later questions. Tomás needs no special setting. He opens the sidebar in his workbook, asks what is on each tab and how everything ties together, and moves on to specific follow-ups from there.